Every evening at six, a chess-coaching site condenses all of its open student conversations in one burst. Its developer assumed this housekeeping was free and exempt from throttling, and separately worried that each later message would pay for the summary again.

Both assumptions are wrong for on-demand compaction, the beta Messages API feature (header `compact-2026-09-04`) that returns a signed `compaction` block summarizing a conversation. The summarization call is an ordinary request as far as billing and rate limits go, so the evening burst costs money and draws on the same limits as other traffic. It shows up as the `compaction` entry in `usage.iterations`, and it is billed even when it ends without producing a summary.

Reusing the result is different. When the site places the block first in `messages` on later requests, no compaction cost is added for sending it back.